A game developer copied a colleague's configuration for a helper program that gives Claude Code extra tools on his own machine. The path in it contains a placeholder written like `%NAME%`. After an update, the helper does not launch, and a message asks for a full path.

The helper is a local MCP server, and the behavior dates from Claude Code 2.1.359 (January 5, 2027). In some cases where a local MCP server's settings hold an unexpanded variable, such as `%NAME%`, Claude Code began either not starting the server or skipping a search-path entry. An unexpanded variable is one still sitting there as literal text, with no value filled in.

The message states the fix: write the full path instead. He replaces the placeholder in the server's settings with the complete path. The change covered some cases, so not every such variable triggers it.